Yuki's homemade C# connector between a school timetabling system and AI applications assembles its messages from strings and loose dictionaries. A misspelled field slipped through twice this term, and she keeps rereading the standard to make sure that her messages still conform.

The official Model Context Protocol (MCP) C# SDK addresses both worries. All official MCP SDKs support protocol compliance with type safety, so Yuki would work through a typed library that follows the protocol instead of maintaining her own message code. The same support is in the TypeScript, Python, Go, Rust, Ruby, Swift, Java, PHP and Kotlin SDKs, regardless of tier. She can rebuild her connector as an MCP server, which exposes tools, resources, and prompts, starting from csharp.sdk.modelcontextprotocol.io. Because each SDK adopts new protocol revisions on its own schedule, she should also check there which revisions are supported.